**`CLAUDE_CODE_DISABLE_SHELL_HEAD_START`**

Setting `CLAUDE_CODE_DISABLE_SHELL_HEAD_START=1` turns off a speed-up that arrived in Claude Code 2.1.327. That speed-up concerns the first Bash command of a session: shell start-up files may now run before the command is approved. They may run even if the command is then refused. The variable switches this early start off.

```bash
CLAUDE_CODE_DISABLE_SHELL_HEAD_START=1
```